**`permission_mode` on `claude_code.tool_decision`**

`permission_mode` is an attribute of the `claude_code.tool_decision` OpenTelemetry event, available in Claude Code v2.1.301 or later. It reports the permission mode that was active when the tool call's permission check began. The possible values are `"default"`, `"plan"`, `"acceptEdits"`, `"bypassPermissions"`, `"dontAsk"`, and `"auto"`. Manual mode has no value of its own name and appears as `"default"`. For a call made by a subagent, the attribute shows the subagent's permission mode rather than the session's.